**Default trust of the auto mode classifier**

The auto mode classifier in Claude Code, which reviews tool calls in place of routine permission prompts, starts with a narrow trust boundary. By default it trusts two things only: the working directory and the remotes configured for the current repo. Other destinations are not trusted yet, so actions such as a push to your company's source-control org or a write to a team cloud bucket are blocked until you add them to `autoMode.environment`.